Two situations produce `` `tool_use` ids were found without `tool_result` blocks immediately after ``, a 400 error in the Claude Messages API. In the first, the message directly after one of Claude's responses lacks a result for a call in that response. In the second, the result exists but other content sits ahead of it. With async tools, the unanswered call can be the wait call (a call to the tool named `wait`) in the last response. Open the next message with a `tool_result` for every call of the response, the wait call included.